**Creating versus retrieving or analyzing**

Some AI work consists of finding information that already exists, and some consists of analyzing data that someone already has. A different kind of work is producing something new, whether a piece of writing, a picture or a block of code. When an AI system makes new content like this, instead of just looking up or examining existing data, it is called generative AI. Teachers meet this distinction in Claude Academy's course AI Fluency for K-12 Educators.